**Sequence for tool results, user input and a harness notice on Claude Sonnet 5.5**

A harness notice is text the application itself sends, such as a reminder. When one goes to Claude Sonnet 5.5 together with mid-turn user input, use this order:

1. The `tool_result` blocks, in a user message.
2. The user's words, as a text block in that same user message.
3. The notice, in a separate mid-conversation system message.

Never combine the notice and the user's words in one block.